**Unsupported settings in programmatic tool calling**

Programmatic tool calling on the Claude API, where Claude writes a script that calls your tools in a code execution container, has three limits as of October 2026. It doesn't support tools marked `strict: true`. It doesn't support `disable_parallel_tool_use`, the `tool_choice` setting that limits Claude to one tool call in each response. And `tool_choice` can't force Claude to call a tool from the script. Check your tool definitions and request settings for these before turning the feature on.